How can a developer stop one huge HTML document from filling Claude's context when the web fetch tool retrieves it? The tool can cut fetched text off at a chosen token count, and the parameter for that count is `max_content_tokens`. Treat the number as a close target and not an exact figure, since real input token usage may land slightly off it. Binary content is outside its reach, so a PDF retrieved by web fetch is not shortened by this setting.